**Q: I'm new to this. ElevenAgents is only for voice bots that answer the phone, right?**

No, it covers more than that. According to the ElevenLabs listing in the Claude marketplace, ElevenAgents creates natural-sounding AI agents of two kinds, voice and chat. Phone answering is one of five uses that the listing names. The other four are customer support, appointment scheduling, billing questions and lead qualification. The listing also says how the agents are made: you create them by describing what you want. With the ElevenLabs plugin connecting Claude to your ElevenLabs workspace, you can build these agents without leaving your Claude chat.